**Session event stream during pull request work**

The session event stream is the Claude Managed Agents (beta) feature for streaming a session's events. For GitHub tasks, a developer can use it to stream events and steer the agent while it opens a pull request. It pairs with GitHub access, where a repository is mounted in the session sandbox and the agent connects to the GitHub MCP server.